Which interface should a knitting-pattern resizer call if it must give Claude Haiku 4.5 a set allowance for working through stitch counts? Its developer has customers on several clouds and expects a different answer for each.

The answer is the same everywhere: the Messages API. The feature is extended thinking, a deprecated setting that gives Claude a target number of thinking tokens. The Claude API, Amazon Bedrock, Claude Platform on AWS, Claude Models on Google Cloud and Microsoft Foundry all list it through the Messages API and no other API. Managed Agents does not offer it.

The request's `thinking` field holds the budget:

```json
{"type": "enabled", "budget_tokens": 4000}
```

The budget must be at least 1,024 tokens and below `max_tokens`. Supported models vary by platform, and Claude 4.7 and later models reject the setting with a 400 error.